Some days a fitness coaching bot works perfectly, and other days it crashes on the very line that reads Claude's reply. The Python code takes `response.content[0].text`. Greetings pass, while requests for a twelve-week training plan break.

The bot uses Claude Opus 5.5 (`claude-opus-5-5`), where adaptive thinking is always on, which means that Claude decides when and how much to think. When it thinks, the Messages API response can place `thinking` content blocks before the `text` blocks. When a request doesn't need thinking, Claude can skip it, and the response has no `thinking` block. The answer's position therefore changes, and neither index 0 nor index 1 is dependable.

Select blocks by their `type` field with the Python SDK:

```python
import anthropic

response = anthropic.Anthropic().messages.create(
    model="claude-opus-5-5",
    max_tokens=16000,
    messages=[{"role": "user", "content": "Build a twelve-week 10K plan."}],
)
print(next(block.text for block in response.content if block.type == "text"))
```